L'Oréal required sophisticated reasoning capabilities for complex analytical and financial tasks involving math, coding and SQL generation, according to the Claude case study on the company. The need applied particularly to conversational analytics, in which employees ask questions in natural language and receive accurate insights. L'Oréal also had wider goals: eliminating repetitive tasks so that employees could focus on higher-value work, accelerating time-to-market, gaining market share and speeding formulation research.